ALL Accor, the Claude marketplace plugin for searching and booking Accor hotels, provides three tools. Its listing names them in this order:

```
search_best_hotel_rates
search_hotel_by_name
get_hotel_offers
```

Two of the names begin with `search_` and one begins with `get_`. The listing gives the tool names without describing their parameters or outputs.